`state_changes` records events, not ongoing status. This array in the `browser_state` block of the Claude API's browser use tool (`browser_toolset_20260801`) is not an inventory of downloads in progress, so each download event is sent one time only. A single block also holds at most one entry for any given `download_id`, the identifier the application assigns to a download. When a download starts and finishes during the same call, the block carries `download_completed` and no `download_started`.